# Troubleshooting: Update External Storage Requests That Fail

This entry covers the Claude API's beta endpoint `POST /v1/organizations/external_storage/{external_storage_id}`, which renames an External Storage (a bucket in the organization's own cloud account) or clears its name.

**Where is the error code?** Read `error.details.error_code` in the response body. Update External Storage has two codes of its own:

| `error.details.error_code` | HTTP status |
|---|---|
| `invalid_storage_arn` | 400 |
| `sandbox_egress_restricted` | 403 |

The endpoint can also return the general HTTP errors that apply to any Claude API method, so error handling should not assume that every failure carries one of these two codes.

**Is the ID in the right form?** The value in the path depends on how the request reaches the API.

- In the usual case, `external_storage_id` is the External Storage ID and starts with `estrg_`.
- Through Claude Platform on AWS, storage whose `provider_config.type` is `aws` is identified by its bucket ARN, written as `arn:<partition>:s3:::<bucket_name>`. The `<partition>` segment is the partition of the region where the bucket lives.

A script written for `estrg_` IDs therefore needs the ARN when it targets AWS-type storage through Claude Platform on AWS.

**Are you trying to clear the name with an empty string?** The `display_name` parameter needs at least one character when it is a string, so `""` is invalid. Send null to remove the name:

```json
{"display_name": null}
```